**Too late to cap a session that started uncapped**

Imagine noticing that a Claude Managed Agents (beta) session costs more than you expected and wanting to put a spending limit on it. If the session was created with no limit, that option does not exist. It is also gone if the session once had a limit and you removed it. The limit in question is the session budget, and creation is the only point at which a session can acquire one, so make the decision then.